**What sections appear in an Enterprise Search digest, and in what order?**

The digest skill in Anthropic's Enterprise Search plugin gives Claude an output template. It opens with a title carrying the date or date range, a line listing the sources scanned (shown with double-tilde placeholders for connected tools), and a checkbox list of action items with person, source and date:

```
# [Daily/Weekly] Digest — [Date or Date Range]

Sources scanned: ~~chat, ~~email, ~~cloud storage, [others]

## Action Items (X items)
- [ ] [Action item 1] — from [person], [source] ([date])
```

After that come Decisions Made, then the topic or project groups, each an activity summary with source attribution. Mentions follow, and Documents Updated comes after them, giving the doc name, who modified it, what changed and the date.